**Q: Porting our EFS marking and status code to C#, with a PHP service next. Do `policy_attestations` and `programs.efs.status` keep their spelling?**

The spelling depends on the SDK language. `policy_attestations` is the field used to mark a Claude Platform user profile as eligible for Enterprise Frontier Safeguards (EFS), and `programs.efs.status` holds the customer's status.

| Field | Language | Name |
| --- | --- | --- |
| `policy_attestations` | Java, PHP | `policyAttestations` |
| `policy_attestations` | C#, Go | `PolicyAttestations` |
| `programs.efs.status` | C#, Go | `Programs.Efs.Status` |

Your C# port therefore uses `PolicyAttestations` and `Programs.Efs.Status`, and the PHP service uses `policyAttestations`. To create and mark a profile in one request, call the SDK's beta create method and pass the `platform-efs-attestation-2026-11-05` beta.